A company's customers, suppliers, partners and competitors, each with descriptors, are saved by the S&P Global plugin's tear-sheet skill for investment banking/M&A, corporate development and sales/business development audiences, but not for equity research. The file is `/tmp/tear-sheet/relationships.txt`. Key quotes, guidance and key drivers, along with quarter and date, are saved for a different trio: equity research, investment banking/M&A and sales/business development, leaving out corporate development. That file is `/tmp/tear-sheet/earnings.txt`. Both are structured text rather than CSV.